**Q: Forty iterations in, my `messages` array holds forty identical one-turn reminders. Is Claude reading all forty? Should I dedupe?**

No on both counts. For turn-scoped system messages (`role: "system"` with `clear_at: "next_user_message"`, in beta in the Claude Messages API under the `mid-conversation-system-clear-at-2026-08-21` header), the model receives only the copies that sit after the last `user` message. Tool-result messages count as user messages, so each round clears the reminders before it, and they never accumulate from the model's point of view.

The older copies cost no input tokens, and they should stay exactly where they are. Removing them would change earlier messages, which works against prompt caching and, on models with preserved thinking, makes later thinking blocks fail the prefix check.